**Recommending Terraform helpers when Terraform work begins**

Say your marketplace offers a plugin called `terraform-helpers`, and you want Claude Code to recommend it once Claude opens a `.tf` file or executes `terraform`. Express the file condition as a glob and the command condition as a command name, then place both in the plugin's `marketplace.json` entry:

```json
{
  "name": "terraform-helpers",
  "source": "./plugins/terraform-helpers",
  "description": "Your organization's Terraform conventions and helpers",
  "relevance": {
    "topic": "Terraform",
    "signals": {
      "cli": ["terraform"],
      "filesRead": ["**/*.tf"]
    }
  }
}
```

An administrator must still allowlist the marketplace before the terminal shows suggestions. The part that carries the two conditions is the `relevance` object.